`NOTE` is the HubSpot activity type that the `crm-autopilot` skill in Anthropic's Small Business plugin uses on its cleanup path. The skill writes a Note, setting `hs_note_body`, when it is flagging something for future review that doesn't fit a field update. More generally, the skill is instructed to use HubSpot's standard engagement vocabulary and not to invent custom activity types.